The Oxford Economics MCP connector is a plugin listed in the Claude marketplace. It gives Claude access to Oxford Economics' research, its reports, and its economic data and forecasts. According to the listing, this material helps users answer questions about economies, markets, sectors, and regions from within Claude.